The `grep -c` check in the OpenShell sandbox quickstart for Claude Managed Agents (anthropics/claude-quickstarts) reports whether the environment key is present in `.env`. It prints a count of matching lines and never the key.

```sh
grep -c '^ANTHROPIC_ENVIRONMENT_KEY=.' .env    # 1
```

An output of `1` means the key is set. An output of `0` means the line is still commented out or has no value. In that state `./start.sh`, the script that starts the sandbox side, would stop with `set ANTHROPIC_ENVIRONMENT_KEY in .env and uncomment the line`.